`late_results`, in Anthropic's Python loop for async tools on the Claude Messages API, is the list of final results from slow calls that have finished. Each entry uses the slow call's own `tool_use_id` and holds the output. The entries come after the answers to the current response's calls, in the same `user` message. The `wait` call itself receives only a status line:

```python
if late_results:
    wait_answer = "A result arrived."
elif running:
    wait_answer = f"No news. The wait ended after {held_seconds} seconds."
else:
    wait_answer = "No call is running."
```